**`NewToolRunner` and `runner.All(ctx)` working together in Go**

`client.Beta.Messages.NewToolRunner` creates the Claude Go SDK's tool runner, a beta helper that executes tools and manages conversation state. It takes a `[]anthropic.BetaTool` first and `anthropic.BetaToolRunnerParams` second, with the request nested under `BetaMessageNewParams`. Ranging over `runner.All(ctx)` yields a message and an error per step.

```go
runner := client.Beta.Messages.NewToolRunner(
	[]anthropic.BetaTool{calculateSum},
	anthropic.BetaToolRunnerParams{
		BetaMessageNewParams: anthropic.BetaMessageNewParams{
			Model:     anthropic.ModelClaudeOpus5_6,
			MaxTokens: 1024,
			Messages: []anthropic.BetaMessageParam{
				anthropic.NewBetaUserMessage(anthropic.NewBetaTextBlock("What's 15 + 27?")),
			},
		},
	},
)
```